A data analyst chose her preferred theme and editor mode in Claude Code's settings menu. She wants to copy those choices to a second computer, and she is puzzled that one repository seems to use a different value from the one she picked.

Both questions trace to Claude Code 2.1.119 (April 23, 2026). That release made `/config` settings, such as theme, editor mode and verbose, persist to `~/.claude/settings.json`. It also made them participate in project, local and policy override precedence, the ordering that decides which value applies when a setting is defined in more than one place.

On 2.1.119 or later, `~/.claude/settings.json` is the file to open for her saved `/config` choices. For the odd repository, she should look for the same setting in project, local or policy settings, where an override may be defined.